**Uploading, sending, inspecting and deleting files in Zoom Team Chat**

Uploading a chat file and sending a chat file are separate operations in Zoom's API. An upload is POST `/chat/users/{userId}/files` (`uploadAChatFile`), while sending uses POST `/chat/users/{userId}/messages/files` (`sendChatFile`). For information about a file, call GET `/chat/files/{fileId}` (`getFileInfo`); DELETE on that same path removes the file (`deleteChatFile`). Together these four form the Chat Files tag of the Zoom Team Chat API, as recorded in the `team-chat.md` reference of the Zoom plugin in Anthropic's knowledge-work-plugins repository.